A lead developer at a small agency ends a planning call with loose ends: three to-dos to record, a summary to save, a demo date to put on the calendar, and a short piece of code that teammates should see. Her team keeps all of this in RingCentral Team Chat.

The RingCentral Chat plugin for Claude handles these as shared artifacts, a category that includes team tasks, notes, calendar events and code snippets. It supports three actions on them: create, retrieve and update. She can create the tasks, the note, the demo event and the snippet from Claude, retrieve them later in the week, and update the event if the date moves. The plugin's listing calls this feature "Event & Task Management" and gives its purpose as keeping team workflows organized. The integration is currently in Beta.